**Question: hi, our admin is creating the Managed Agents webhook endpoint for me tomorrow. what do I ask her to save, and where does it go in my app?**

Ask her to copy the signing secret before she leaves the creation screen. It starts with `whsec_`, is 32 bytes, and the Console shows it once, at the moment the endpoint is created. She should store it right then.

On your side, set it as the environment variable `ANTHROPIC_WEBHOOK_SIGNING_KEY` in the process that receives the webhooks. The beta SDK method `client.beta.webhooks.unwrap()`, which verifies each delivery's signature, reads the secret from there. In Python that needs no extra argument:

```python
import anthropic

client = anthropic.Anthropic()  # reads ANTHROPIC_WEBHOOK_SIGNING_KEY from env
```

If the value goes missing, the Console's Manage -> Webhooks page supports rotating the secret.